**Q: I want to give Claude Opus 4.5 a really large thinking budget, say 50,000 tokens, for some hard analysis jobs. Anything to watch for?**

Timeouts are the main risk. With extended thinking, the legacy Claude API mode set through `budget_tokens`, budgets above 32,000 tokens make for long requests, and the way to avoid timeouts is to send them through batch processing. A 50,000-token budget is past that threshold, so submit those jobs as batches. Remember too that `max_tokens` must be larger than the budget so the answer has space. Larger budgets bring diminishing returns and more latency, so check `usage.output_tokens_details.thinking_tokens` to see whether the model uses that much.